Elena, a site reliability engineer, recalled an old shell mode command from her Claude Code history. It contained a `[Pasted text #N]` placeholder, the tag for a large paste. She pressed Enter, a notification named a missing paste, and the command stayed in the input box.

The cache file for that paste under `~/.claude/paste-cache/` had been deleted. Claude Code never sends the literal `[Pasted text #N]` string in that situation, and it shows a notification naming the lost paste. What follows depends on the prompt:

- A plain prompt with text remaining is sent without the placeholder.
- A shell mode command or `/` command, where removal would change what runs, is cancelled, as is any prompt that removal would leave empty. The original text stays in the input, placeholder included.

Elena deletes the placeholder or edits the command, then resubmits.